# Email to a colleague moving a tool-using app to a newer Claude model

Subject: your questions about the calendar assistant

You asked whether the calendar tools can come along when the app leaves claude-opus-4-6. Tool definitions are supported on that model and on its 4-series relatives claude-opus-4-5-20251101, claude-opus-4-7, claude-opus-4-8, claude-sonnet-4-6 and claude-haiku-4-5-20251001, and also on claude-mythos-preview. Your target, claude-opus-5-6, is supported too. If you want alternatives from the 5 series, the feature covers claude-opus-5 and claude-opus-5-5; claude-sonnet-5, claude-sonnet-5-5 and claude-sonnet-5-6; claude-haiku-5-5; claude-fable-5, claude-fable-5-1 and claude-fable-5-2; and claude-mythos-5, claude-mythos-5-1 and claude-mythos-5-2.

Your second question was about hosting. Defining tools is marked stable on Microsoft Foundry, on Amazon Bedrock (bedrock-runtime included), on Claude Platform on AWS, on the Google managed and Anthropic managed versions of Claude Models on Google Cloud, and on the Claude API. To try things out, you need a Claude API key plus either a working SDK or cURL.

You also wondered whether the app's system prompt should list the tools. The Claude API handles that: for any request with the `tools` parameter, it assembles a system prompt from the tool definitions, the tool configuration and whatever system prompt you pass. The assembled text starts with "In this environment you have access to a set of tools you can use to answer the user's question." The order of the remaining parts is:

1. formatting instructions
2. tool definitions in JSON Schema
3. your own system prompt
4. tool configuration

Your text about working hours and time zones lands in the third slot, after the calendar tool definitions and ahead of the tool configuration.